**To save budget I sized one speed-up from request logs and timed another on a lone call. Have those two earned a place in the final setup?**

Not yet. Both routes show seconds only, and neither tells you whether quality held on your Claude API workload. In a measured latency search, a change timed on one request or sized from logs still has to meet the eval once.

There are two places where that can happen: inside a combination (a set of changes switched on together), or in the later check that removes each kept change once from a result. Your log-sized change is restricted here, since changes sized from logs aren't crossed into the combinations. It meets the eval in the passes of that later check.